After your app runs a tool that Claude called, it sends the result in a new Messages API request, and that request must also hold Claude's previous turn. Don't filter the turn down to its text and `tool_use` blocks. If it contains progress updates, the status notes that Claude writes between tool calls (shown with the beta setting `thinking.display: "updates"`), they're thinking blocks and follow the usual rule for those: the whole response is added to `messages`.